**Q: Zoom plugin, iOS Meeting SDK preflight runbook: what does it cover, and in what order?**

The Meeting SDK iOS 5-Minute Preflight Runbook, part of the partner-built Zoom plugin for Claude, has eight numbered parts to work through before deep debugging:

1. Confirm the integration surface.
2. Confirm the required credentials.
3. Confirm the lifecycle order.
4. Confirm event and state handling.
5. Confirm cleanup and upgrade posture.
6. Run the quick probes.
7. Use the fast decision tree, which maps symptoms to likely causes.
8. Consult the source checkpoints, which list the official docs and the raw docs in the repo.